# Design note: reacting to workspace changes with Agent SDK hooks

**Scope.** This note covers an agent built on the TypeScript Claude Agent SDK that works across several repositories during one session. Hooks, the callbacks that the SDK invokes on agent events, keep the environment current. All seven events below are TypeScript-only, so the design can't be carried over to Python SDK callbacks.

**Directories.** Two events separate moving from adding. `CwdChanged` fires when the working directory changes mid-session, and the design uses it to reload environment variables for each directory. `DirectoryAdded` fires when a working directory is added mid-session, and the design uses it to install the dependencies of a newly added repository.

**Files.** Three events watch different things:

- `ConfigChange` responds to a change in a configuration file. It will reload settings dynamically.
- `InstructionsLoaded` responds to a `CLAUDE.md` or rules file being loaded into context. It will record which instruction files the agent received.
- `FileChanged` responds to a watched file being modified, created or deleted. It will reload configuration when project files change.

**Worktrees.** `WorktreeCreate` is different in kind from the others, because it replaces a step instead of observing one. It fires when Claude Code needs a worktree, and the hook creates that worktree in place of git. The callback then returns the location in `hookSpecificOutput.worktreePath`. A callback that only logs doesn't do this event's job.

`WorktreeRemove` is the counterpart, used to clean up workspace resources. Its trigger is the removal of a worktree that a `WorktreeCreate` hook created, so the design registers the two events as a pair.